For a budget review, a finance manager at an engineering company wants daily Claude usage going back as far as possible, and she pencils in October 2025 as the first month.

The Claude API's Get Activity Summaries endpoint (`GET /v1/organizations/analytics/summaries`) supplies the daily series, but it cannot reach that far back. Its one required query parameter, `starting_date`, can be no earlier than 2026-01-01. The value is a UTC date in YYYY-MM-DD format, and it is inclusive, so the named day is the first entry returned. The earliest possible request is this one:

```
GET /v1/organizations/analytics/summaries?starting_date=2026-01-01
```

A single request may span at most 366 days. Her company must be on a Claude Enterprise plan, and the API key needs the `read:analytics` scope.